A QA lead collects the findings of Claude Code's helper agents into a test report. For some helpers, her script now captures only a short sign-off line or nothing at all, even though Claude clearly received detailed results.

Her script reads `last_assistant_message` in a `SubagentStop` hook. On Claude Code v2.1.271 or later, a subagent that runs with the `SubagentHandback` tool delivers its report through that tool before it stops. `last_assistant_message` then holds only the closing text, if any, which is not the delivered report.

The report is the `message` input of that tool call. A `PreToolUse` or `PostToolUse` hook matched on `SubagentHandback` receives it as `tool_input.message`:

```json
{
  "hooks": {
    "PostToolUse": [
      {
        "matcher": "SubagentHandback",
        "hooks": [
          {
            "type": "command",
            "command": "/path/to/save-report.sh"
          }
        ]
      }
    ]
  }
}
```

Her `save-report.sh` reads the JSON from stdin and stores `tool_input.message`.